A support lead at an appliance repair company triages bug reports for its remote video diagnosis tool. Two tickets arrive with nearly identical console screenshots full of blocked cross-origin requests. In one the call went smoothly, and in the other the technician could not get into the session. She has to decide which deserves engineering time.

Both screenshots show repeated CORS errors to `log-external-gateway.zoom.us`, and the tool runs on the Zoom Video SDK for web. The troubleshooting guide in the partner-built Zoom plugin gives one rule: "Treat as noise unless accompanied by actual join or media API failures." Its reasoning is that these errors are usually telemetry-only and do not block the core session or media. By that rule the first ticket is noise. The second includes a real join failure, so it meets the exception and should be investigated.